In `1 - e^(-lambda·TTL)`, the Poisson approximation of Claude API prompt-cache hit rate, lambda is the arrival rate in requests per second and TTL is the cache's time to live. The formula is a fallback for cases where aggregate request volume is the only thing known; logged timestamps call for a TTL-walk simulation instead. Written in Python, with the TTL in seconds to match lambda:

```python
import math

def poisson_hit_rate(requests_per_second, ttl_seconds):
    return 1 - math.exp(-requests_per_second * ttl_seconds)
```